Valid values for `expiresInSeconds`, the expiry argument of a Claude Files API upload in the Anthropic PHP SDK (0.43.0 or later, no beta header), are whole numbers of seconds. The floor is 3,600, which is 1 hour, and the ceiling is 7,776,000, which is 90 days. Counting begins at the upload, and the value cannot be changed later. This upload uses the maximum:

```php
use Anthropic\Core\FileParam;

$file = $client->files->upload(
    file: FileParam::fromResource(fopen('upload_me.txt', 'r'), contentType: 'text/plain'),
    expiresInSeconds: 7776000,
);
```